**What should my first prompt look like if I want Claude to plan a literature review?**

Claude Academy's example prompt, written for Claude with PubMed connected, has four parts. It opens with the topic: the gut-brain axis and its role in mood disorders, specifically depression and anxiety. It then lists the sub-questions to understand, such as "Evidence for probiotic interventions in clinical trials". The third part is the search request: "Search PubMed for the most relevant papers from the last 5 years and create a structured reading guide that helps me prioritize what to read first." Last, it specifies the output, a Word document with clear visual hierarchy, color-coding by study type, and space for notes. Substitute your own topic and sub-questions and keep that order.